A technical writer preparing a recorded tutorial on Zoom sign-in meets a four-letter abbreviation in his script and needs to know what it expands to, which standard to cite and how to say it aloud. The Zoom plugin for Claude, in anthropics/knowledge-work-plugins, answers all three in the terminology table of its `zoom-oauth` skill.

According to the skill, PKCE stands for Proof Key for Code Exchange. It is defined in RFC 7636, and it is pronounced "pixy". He can write the full name on first use, cite RFC 7636 on the slide, and say "pixy" in the voice-over.

For context in the tutorial, the same skill says who needs it: public clients, such as mobile apps and SPAs, which can't keep secrets and add PKCE to the authorization code flow.